**A polite "no" in the text versus a classifier's decline**

Two users of a coding assistant built on the Claude API are turned down, and the HTTP logs show 200 for both. The first user reads a few sentences in which Claude says it won't help. That is ordinary text, and it doesn't trigger fallback to another model. The second user's request was stopped by a safety classifier, the kind of decline that does trigger fallback. To tell which case a response belongs to, read its `stop_reason` field: the classifier's decline is the one marked `"refusal"`.